HTTP `404` is the answer that an LLM gateway gives to Claude Desktop's `GET /api/oauth/usage` request in order to show no limits. The gateway should also answer `404` if a credential helper prints one key for several users. In that setup, each of those users would otherwise see the key's limits as their own under **Settings > Usage**.